**Anatomy of a `configs` entry**

*Writing a small validator for our Claude Managed Agents definitions. What identifies an item in the toolset's `configs` array, and what else goes in it?*

In `agent_toolset_20260401`, an entry is identified by `name`, which must be a built-in tool name such as `web_search`, `bash` or `edit`. It can also carry `enabled`, a `permission_policy` governing how calls are handled, and an optional `type` with the same value as `name`:

```json
{ "name": "web_search", "type": "web_search", "enabled": false }
```

An entry's settings override the toolset-wide `default_config` baseline for that tool. Let your validator accept additional fields on `web_search` and `web_fetch`, since those entries also take domain lists, a cap on fetched content and a search location. Claude Managed Agents is in beta, header `managed-agents-2026-04-01`.